**Why a theme disappears when a second mod loads**

Colors, a backdrop, a message style, or a sound that a Claude Code mod set in the Desktop app's Code tab can vanish in the middle of a session. One cause is a later theme call, from the same mod or from a different one: both `$.theme.set` and `$.theme.clear()` drop whatever an earlier call had set, and parts from separate calls don't add up. Two habits prevent the loss. Within your own mod, put each part of the theme in a single `$.theme.set` call, and keep just one mod active that sets a theme.